**Asked tersely:** Coding product, Claude Sonnet 5. Which effort level?

**Answer:** Use `xhigh` or `high`. Effort is the parameter that trades Claude's intelligence against token spend, and those two levels are the advised settings for maximizing both performance and token efficiency in coding products on Claude Sonnet 5. The model defaults to `high`, and `xhigh` is the recommended setting for the hardest coding and agentic use cases. Effort is one part of the advice. The others are adding autonomous features such as an auto mode and reducing how many human interactions your users need to provide.